**A mistyped date in the fallback beta string**

HTTP status 400 is what the Claude API sends back when a request carries an unrecognized refusal-fallback beta value, whether the date was guessed or mistyped. When a call that uses the beta `fallbacks` parameter fails this way, compare the string in `betas` character by character with the two accepted values, `server-side-fallback-2026-06-01` and `server-side-fallback-2026-07-01`. Every other `server-side-fallback-*` string produces that error.